**`tolerances`, `unreadables` and `questions_for_estimator` (claude-for-manufacturing geometry estimate)**

`tolerances`, `unreadables` and `questions_for_estimator` are three required lists in the claude-for-manufacturing plugin's geometry estimate contract. `tolerances` holds every tolerance read, each with `characteristic`, `value`, `reading_basis`, `source_ref` and `key_characteristic` (the drawing's KC label or null). `unreadables` says what could not be read, where, and why it matters. `questions_for_estimator` is a list of strings covering inferred datums, assumptions in the operation list, and anything the estimator must rule on at Gate 3, the estimator's review. The last two may be empty, and an empty `unreadables` means everything was read.